**I'm an org admin, so I figured I could switch off Anthropic's human review on a new workspace myself. Why am I getting `approval_required`?**

Switching human review off needs more than a setting in your request. The organization must have Anthropic's approval first. When a call to the Claude API's beta Create Workspace endpoint (`POST /v1/organizations/workspaces`) sets `inference_data_privacy.human_review` to `disabled` and the organization lacks that approval, the call fails with HTTP 400 and the error code `approval_required`.

To get approval, contact Anthropic support and request it. The `inference_data_privacy` field also requires `efs-2026-10-01` in the `anthropic-beta` header. Human review stays off only while the setting is `disabled` and Anthropic's approval still stands.